`zoom-oauth` is the reference skill for Zoom authentication in the Zoom plugin, a partner-built Claude plugin for planning, building and debugging Zoom integrations. Its file is partner-built/zoom-plugin/skills/oauth/SKILL.md in the GitHub repository anthropics/knowledge-work-plugins. The skill's description says to use it after routing to an auth workflow. It covers choosing app credentials, grant types, scopes and token refresh behavior, and it also applies when debugging Zoom OAuth failures.